Continuing to explore opportunities in industrial agentic AI, and spending API credits on more building and experimenting, was the post-hackathon plan of one of the two people behind the factory-maintenance system ARIA (Adaptive Runtime Intelligence). Anthropic described that plan in its June 15, 2026 article on the Built with Opus 4.7 hackathon winners. The builder was Adam Hnaien, who worked on ARIA with Idriss Benguezzou.